**The backslash escape in Claude Code skill content**

A single backslash directly before an argument placeholder escapes it in a Claude Code skill. It applies to a `$` that precedes a digit, `ARGUMENTS`, or a declared argument name:

```text
\$1.00
```

A backslash before any other `$` is left unchanged. Doubling it, as in `\\$1`, leaves both backslashes in place and `$1` still expands to the argument value. The escape covers argument placeholders only, so it doesn't prevent substitution of a `${CLAUDE_*}` variable where that variable applies.